Creating environments on a self-hosted Claude Managed Agents server falls to administrators. An administrator may also need to see which workers an environment has, since a worker must poll an environment for a blank agent's built-in tools to run. That information is in the server's browser console, on the environment's **Workers** tab.